Sales reps at a payroll services company keep losing deals to two rivals. Their team lead, Amara, wants a reference sheet showing how those rivals describe themselves and which claims nobody in the market is making yet.

The `/competitive-brief` command, part of the Marketing plugin for Claude, researches competitors and generates a positioning and messaging comparison. The comparison includes content gaps, opportunities and threats.

Amara runs it in Claude as:

```
/competitive-brief
```

Both of her needs are among the command's intended uses. One is building sales battlecards, the reference sheets that reps use when selling against a competitor. The other is finding positioning gaps. The comparison gives her material on how the rivals present themselves, and the gaps and opportunities point to ground her company could take.